**Checking a text replacement before Claude Code applies it**

A hook author who wants to compare the outgoing and incoming text of a change to an existing file can do so in a Claude Code PreToolUse hook, which runs ahead of the tool call. The text being searched for arrives as `tool_input.old_string`, and its substitute as `tool_input.new_string`. Whether all occurrences change is the boolean `replace_all`, and the target file is the absolute `file_path`, which uses backslash separators on Windows. These fields belong to the `Edit` tool.

```json
"tool_input": {
  "file_path": "/path/to/src/app.ts",
  "old_string": "oldName",
  "new_string": "newName",
  "replace_all": true
}
```